**Questions to ask when an AWS KMS key fails verification**

Where was Anthropic's role given access? If the answer is IAM, verification of the customer-managed encryption key (CMEK) fails, and the access has to be in the key policy itself. Does the organization ID in the policy start with `org_`? Strip that prefix so that just the UUID sits in the `org_uuid` condition. Is any workspace that has the key attached absent from the policy? Its compartment ID belongs in the `compartment_uuid` condition, along with those of the other attached workspaces.